**Q: A colleague told me the Salesforce connector for Claude isn't only for looking things up, and that you can use it to set up Salesforce itself. Is she right?**

She is, going by the connector's listing in the Claude marketplace. The listing calls the connector the Salesforce MCP Server and addresses two groups of users. Knowledge workers get uses such as asking about pipeline and summarizing cases. Builders are the second group, and the listing says they "can use the Salesforce MCP server to configure and customize Salesforce." The stated purpose is speed: in the listing's words, builders do this "to move their teams faster than ever." Configuration and customization are therefore an advertised use of the connector alongside access to data.